A test engineer at a print shop keeps a log of the odd values that could land in a `revision` field meant to hold a whole number: `"3"`, `three`, `3.0` and `null`. Before he signs off on a fix, he wants to know what would actually stop them.

Strict tool use in the Claude Messages API relies on grammar-constrained sampling. When a tool has `strict: true`, the API first compiles the tool's JSON Schema into a grammar, a set of rules stating which tokens may come next at each point in the input. Each time Claude picks the next token of the tool call, only tokens the grammar allows are available. After `"revision":` in an integer field, `3` can be picked and the other four cannot. As of October 2026, refusals, responses cut off at `max_tokens`, and changed capitalization of `enum` or `const` strings remain exceptions.